**`onComplete` and `onCompleteFuture()` in Java SDK 3.19.0**

`onComplete`, a method of the handler of an async stream in the Anthropic Java SDK, gained a new trigger in version 3.19.0 (2026-12-09): it was now also called when the `AsyncStreamResponse` is closed before its response arrives. `onCompleteFuture()` changed in the same release. Canceling the future that it returns started to close the `AsyncStreamResponse` or `AutoPagerAsync`, which in earlier versions ran on to its end.